# How to Show Phase Names for a Managed Agents Workflow Run

A dynamic workflow run in Claude Managed Agents (beta) is a piece of multi-thread work that the session's agent starts, and its workflow can declare phases. A progress display needs their names, which take a lookup.

1. On `workflow_run.created`, store the `phases` list under the run's id. Each declared phase has three fields: `id`, `name` and `description`.
2. On `workflow_run.phase_started`, read `workflow_run_id` and `workflow_run_phase_id`. This event has no name field. Today the phase id always equals an `id` in `phases`, so resolve the name from the stored list, and show the raw id if nothing matches.
3. On `workflow_run.phase_ended`, read `workflow_run_id`, `workflow_run_phase_id` and `phase_started_id`. Use `phase_started_id` to pair this end with its start.

This Python code handles the first two steps, with each event already parsed into a dictionary:

```python
phase_names = {}

def on_created(event):
    phase_names[event["workflow_run_id"]] = {
        p["id"]: p["name"] for p in event["phases"]
    }

def on_phase_started(event):
    phase_id = event["workflow_run_phase_id"]
    names = phase_names.get(event["workflow_run_id"], {})
    print("Started:", names.get(phase_id, phase_id))
```

The fallback matters because the API does not promise that `phases` is complete. Today it contains all of a run's phases, which run one at a time in list order. A client should still accept an empty list, a started phase that is missing from the list, several phases open at once, and listed phases that never start.